The `severity` filter on the TRES Finance `financialIssue` query, which lists problems found during cost basis calculation, takes `"high"`, `"medium"` or `"low"`. Values must be lowercase because the API uses DB-stored values. The tres-cost-basis skill in the TRES Finance plugin for Claude Code warns against filtering by `type` in the query, since that filter relies on internal DB values that may not match display names. Claude should fetch all issues and filter or group them when presenting.

```json
{"limit": 50, "offset": 0, "severity": "high"}
```